`initSdk` and `InitConfig` are the two names to look at when Zoom Video SDK initialization fails in a Flutter app. The Zoom plugin for Claude, in its Flutter troubleshooting guide, says to confirm that `InitConfig` uses this setting:

```
domain: "zoom.us"
```

The guide also says to catch `PlatformException` from `initSdk` and to log three of its fields: `code`, `message` and `details`.